**We standardize on a Claude Code release that's a bit older than the one our self-hosted Agent Proxy currently runs. Is it fine to downgrade the proxy to match?**

No. Don't move a self-hosted Agent Proxy to an older Claude Code for that reason. The one exception is rolling back an update that you made to the proxy.

The Claude Code version matters here because it determines the proxy version: each Claude Code version pins one proxy version and its SHA-256, and the proxy changes version when it restarts. To be ready for the exception, record the proxy account's `claude --version` output before each update on a VM, and keep the old Claude Code and proxy version on disk until a runner's session has worked through the updated proxy.